**Reserved names for official Anthropic plugin marketplaces**

Certain names for plugin marketplaces (the catalogs Claude Code installs plugins from) are set aside for official Anthropic marketplaces, `claude-community` among them. A repository has to live under `github.com/anthropics/` to use one. Suppose a marketplace on your machine has a reserved name but was registered from somewhere else. Refreshing it from the shell with `claude plugin marketplace update <name>` then produces the error `Marketplace "<name>" is registered from an untrusted source`, which goes on to name the reserved name and the fix.